Lena builds mobile games and has just confirmed that her Claude subscription is paid up and active. Claude Code still answers her requests with "This organization has been disabled", which seems to contradict what her account page shows.

Both things can be true at once. The error means that the API rejected the request because the credential Claude Code sent belongs to a disabled organization. That credential can be something other than her subscription login: an API key can override the subscription login, and Claude Code then sends the key. An active subscription does not help while such a key is the credential in use. Lena needs to find the API key that is overriding her subscription login and replace it.